### Is the per-customer Safety Case filter exhaustive?

*I've treated the `UserProfileID` filter in our C# Safety Case poll as complete. Safe assumption?*

It isn't. When your platform holds a customer's bucket under Anthropic's Enterprise Frontier Safeguards (EFS), the `user_profile_id` query parameter narrows your Safety Case poll to that customer, but the filter can miss a Safety Case. To check, list Safety Cases without the parameter and match the customer's ID yourself against the transcript field.

Names by language:

- C# and Go: `UserProfileID`, matched against `Transcripts[].UserProfileID`
- Java: `userProfileId`, matched against `transcripts[].userProfileId`
- PHP: `userProfileID`, matched against `transcripts[].userProfileID`
- Default: `user_profile_id`, matched against `transcripts[].user_profile_id`

A match in the unfiltered list that the filtered poll lacked is a missed case.